**Adaptive thinking as the fix for effort errors**

`thinking: {"type": "adaptive"}` clears both effort errors that the Claude API returns on models that limit effort while thinking is off: the one for `xhigh` or `max`, and the one for changing level mid-conversation. Omitting the `thinking` field works too.

```json
{
  "thinking": {"type": "adaptive"},
  "output_config": {"effort": "xhigh"}
}
```

Type `"enabled"` is no substitute, since these models reject it. If thinking has to remain off, pick a single level, `high` or below, and hold it.